**Telling `anthropic` and `custom` skills apart in a Managed Agents session**

The `type` value separates the two skills attached to the agent in the example response for archiving a Claude Managed Agents session (beta). One reads `anthropic` and has the short `skill_id` `xlsx` at `version` `"1"`. The other reads `custom` and has the identifier `skill_011CZkZFNu9hAbo3jZPRgTmx` at `version` `"2"`. Versions are written as strings there. Both entries belong to the `agent.skills` list of the Archive Session response.